A bicycle shop rents a basic server that drafts product descriptions with Claude. The host gives the code no signed token saying what the workload is. The owner also uses a spreadsheet add-on whose settings screen has a single box asking for a key.

Both cases call for a Developer API key. This Claude API authentication method is the one to choose on a server with no identity provider, or in a tool that asks for a key. It is a secret that you create and send with each request, and it can reach one workspace or several.

In the Claude Console, a Developer API key is labeled simply "API key" and is listed on the **API keys** page. The shop should not confuse it with an Admin API key, which manages and reports on an organization and can't call Claude.